**Do you already know which page you need?**

That question separates two Claude API tools. A research assistant handed a particular report in PDF form, or a particular webpage, needs its whole content, and the web fetch tool retrieves it. An assistant asked about events past Claude's knowledge cutoff needs to look for information and cite where it came from, which is the job of the web search tool. Either way the work runs on Anthropic's infrastructure, because both are server tools.